`client.Messages.Create` in the Anthropic C# SDK submits a Messages request to the Claude API. It is awaited on an `AnthropicClient` and receives a `MessageCreateParams` object. In a first call, `Model` is set to the constant `Model.ClaudeOpus5_6`, `MaxTokens` is 1000, and `Messages` contains a single `UserMessageParam` whose `Content` is the question.

```csharp
using Anthropic;
using Anthropic.Models.Messages;

var client = new AnthropicClient();

var message = await client.Messages.Create(new MessageCreateParams
{
    Model = Model.ClaudeOpus5_6,
    MaxTokens = 1000,
    Messages =
    [
        new UserMessageParam
        {
            Content = "What should I search for to find the latest developments in renewable energy?",
        },
    ],
});
```